**What goes in the request body when creating a plugin over HTTP? JSON?**

It is `multipart/form-data`, not JSON. `POST /v1/organizations/plugins`, part of the Plugins API for Claude Enterprise organizations, takes three fields:

- `files[]` carries the plugin content, either as a single `.zip` or `.plugin` archive or as one part per file.
- `marketplace_id` is optional and must name a `manual` marketplace that your organization owns. If you omit it, the plugin goes into your organization's library marketplace, which is created the first time it is used.
- `release_notes` is optional and holds up to 5,000 characters. The notes appear in the version history in claude.ai and are returned on the version object.